Fatima has one engineer to spare for agent integration work and wants the result to keep paying off after that person moves on. She asks which piece is likely to gain value without constant rebuilding.

Anthropic argues that as production agents move to the cloud, the Model Context Protocol (MCP) becomes the critical layer, and the one that compounds. A remote MCP server already reaches every compatible client in any deployment environment, and the protocol handles auth, interactivity and rich semantics. The compounding comes from outside her team: as more clients adopt the spec and more extensions land in it, the same server becomes more capable without its builder shipping anything new. On that argument, a remote MCP server is where Fatima's engineer should spend the time.